**Telling "empty" from "absent" in MCP resource responses**

A client asking an MCP server for a resource (context data identified by a URI) needs to distinguish two outcomes: the item is there but holds nothing, or the item isn't there. A response that lists no contents could be read either way. To remove that doubt, the 2026-07-28 Model Context Protocol specification makes servers report absence as JSON-RPC error `-32602`, and it prohibits them, at the MUST NOT level, from answering with an empty `contents` array when the resource doesn't exist.